Diffit, a plugin for classroom resources in the Claude marketplace on claude.com, has two tools named under the "Tools" heading of its listing:

```
create_resource
get_resource_status
```

They appear in that order, with `create_resource` first and `get_resource_status` second. The same listing says that a user asks Claude for what they need and Diffit generates the resource while the user watches.